**Q: I'm browsing Anthropic's financial-services repo on GitHub. Is there anything in it about how a quarterly earnings note should be written?**

Yes. In the repository anthropics/financial-services, the earnings-reviewer agent plugin has an earnings-analysis skill, and that skill includes a reference file called best-practices.md. It is titled "Best Practices, Examples, and Quality Guidelines" and covers earnings update reports, the notes an analyst writes after a company reports quarterly results. The file gives examples of good and bad headlines, ten tips for success, a list of common mistakes to avoid, and quality control checklists to verify before a report is delivered, including checklists for content and analysis, format and length, and citations.